**Checklist before a Security posture rule goes live**

Anthropic's sample rules for detecting changes in an organization's Security posture are starting points: a plain description and a query that belongs to no particular query language. Work through these items when adapting one.

- [ ] **The data is in place.** The Compliance API is enabled, and your security information and event management (SIEM) system stores the activities that the Compliance API Activity Feed records. The rules have nothing to read otherwise.
- [ ] **Every name in the query resolves.** Names such as `type`, `status` and `actor.type` are Activity Feed fields. `stored_at` stands for the time you stored an activity, so point it at whatever records that time in your SIEM. Anything else, `allowed_user_ids` for example, is a list or alias that you supply.
- [ ] **The time range has been added.** The sample queries omit it. Unless the rule says otherwise, each run covers the period since the last completed run, and the period is measured by `stored_at`. Using `created_at` for this risks skipping activities that arrive late.
- [ ] **Counting happens after deduplication.** If the rule counts activities, remove duplicates by `id` first.
- [ ] **Unfamiliar values survive ingestion.** Look for any filter that discards an activity because its `control`, `action`, or `status` value is not one a rule lists, and remove it. New values can appear in these fields, and a new `action` value can record an acceptance of risk. The sample rule for accepted risks matches on `status == "accepted_risk"` without listing `action` values, and it can only match an activity that your pipeline kept.